A growth analyst at a mobile app company spends her days looking at how people use the app. When the marketing team adopts a new plugin, she asks whether the tool that holds her usage data has a place in it.

It has one under Product analytics, a connector category of the marketing plugin in Anthropic's GitHub repository anthropics/knowledge-work-plugins. Plugin files write this category as the placeholder `~~product analytics`, which stands for whichever tool the user connects there. The included server is Amplitude, and the other options listed are Mixpanel and Google Analytics. "Included" means that the plugin's `.mcp.json` file pre-configures the MCP server, the connector for that tool. She is not bound to Amplitude, since any MCP server in the category works. The category is separate from Marketing analytics (`~~marketing analytics`), which includes Supermetrics instead.